**`allowedWorkspaceFolders`**

`allowedWorkspaceFolders` is a Claude Desktop policy key that names the filepath or filepaths a user can mount to Cowork. Its type is a string array written as JSON, and its default is unrestricted, so the policy places no limit on mounted folders until an administrator sets it. Team and Enterprise administrators can deploy it as a system policy, and on the Enterprise plan the control is also available in Organization settings (beta).